A profile has to exist before it can be adjusted, so a missing product-legal config, or one still holding `[PLACEHOLDER]` values, means the user is sent to `/product-legal:cold-start-interview`. The message reads: "You haven't run setup yet. Run `/product-legal:cold-start-interview` first — customize is for adjusting a profile you already have." This check belongs to the first step of `/product-legal:customize` in Anthropic's claude-for-legal repository, where Claude is told to read `~/.claude/plugins/config/claude-for-legal/product-legal/CLAUDE.md` along with the shared `~/.claude/plugins/config/claude-for-legal/company-profile.md` in the directory above.